The ID of a newly created Claude API agent appears on screen right after you approve a plan, beside the file that produced it:

```text
± Name                    Status
+ ./agents/summarizer.md  created    agent_011CYm1BLqPXpQRk5khsSXrs

Resources  + 1 created

State written to ./claude-lock.json
```

Before that approval, you were shown the credentials in use (for instance an API key from `ANTHROPIC_API_KEY`), the host, the organization and the workspace, along with a notice that `./claude-lock.json` did not exist yet. This output comes from a first run of `ant apply` (`ant` CLI 1.30.0 or later).